**`init_script` update entry**

`init_script` marks a change to an environment's init script, called the setup script in Claude Code, within the `updates` array of the Claude Compliance API's `environment_updated` activity. It records only size and digest on each side: `previous_size_bytes`, `current_size_bytes`, `previous_sha256` and `current_sha256`. The script itself is never recorded. Each digest is the SHA-256 of the script's UTF-8 bytes, written in lowercase hex. When no script is set, the size is 0 and the digest is that of the empty string.